**What about sessions that were created before my fix?**

*After a risk detection flag, I trimmed an agent's tool list in self-hosted Claude Managed Agents. Several older sessions are still around, and two are running.*

Those sessions still have the tools they were started with, because editing the agent doesn't change them. First interrupt the two that are running. Then go through every session belonging to the agent and pick one of two actions for each: update the session's tools, or archive the session. Think before choosing the second option. Archiving is permanent, with no undo, and an archived session can lose its files.